**A colleague insists we pay Claude's token rate the moment a PDF is uploaded, even if nobody ever asks about it. True?**

Your colleague is mistaken. In Claude's Files API, the file operations themselves (upload, list and delete) are free. In Python terms, `client.files.upload()`, `client.files.list()` and `client.files.delete()` add nothing to the bill.

Charges arise when a Messages API request uses the file. Once a content block references it by `file_id`, the file's content is billed as input tokens. A PDF that is uploaded, listed and later deleted without appearing in any message therefore incurs no token charge. Referencing by ID saves you from uploading the file again, but the content you use in messages still counts as input.